**The approval dialog for Claude apps gateway policies**

A Claude apps gateway can push managed settings to developers' Claude Code clients through the policies in `gateway.yaml`. These settings arrive over the network, so Claude Code shows a security approval dialog before it applies sensitive ones such as hooks.

Variables in a policy's `env` block fall into two groups. Claude Code applies some without any dialog, including model selection settings and numeric limits. Others can require the developer's approval. A non-empty proxy value, a non-empty base-URL value, and a non-empty `OTEL_EXPORTER_OTLP_ENDPOINT` value always require it. The dialog names each variable that needs approval.

Declining has a firm result: Claude Code exits that session instead of applying the policy.

Some runs have no way to display the dialog. These non-interactive runs include `claude -p`, an Agent SDK session, and a session in Claude Desktop's Code tab. Such a run applies the pushed settings for that one run and doesn't record them as approved. The developer therefore still meets the dialog in the next interactive session.

These rules determine what happens when an administrator adds a new hook, or any env var that triggers the dialog, to a broad policy. Every developer whom the policy matches sees the dialog in their interactive sessions. An interactive session that is already running shows it on the next hourly poll. A developer with no such session sees it at the next interactive startup.